**Q: Both Helm charts installed cleanly. What's a quick end-to-end proof that self-hosted Claude Managed Agents really runs tools in a sandbox pod?**

Match a hostname to a pod. With the `ant` CLI pointed at your server, create an agent and start a session in the environment `default`, which the charts create. The quickstart names `compose-sandbox` at that step, so replace it. Ask the agent to run `hostname`, and it replies with the hostname of the pod that ran the command. In another terminal, run:

```bash
kubectl -n cma get pods
```

A pod with that name should be listed beside the dispatcher's. By default the pod goes away about 5 minutes after the agent's turn ends. If you don't see it, have the agent run `hostname` again and repeat the listing. Ctrl+C leaves the chat.